**Sample notice to client teams before a self-hosted Claude Managed Agents restore**

A platform team can adapt this message for the developers whose applications call its deployment.

> We are rolling back last week's upgrade of our self-hosted Claude Managed Agents deployment. The old release refuses the database that the upgrade migrated, so we will replace the database with a backup and start the release that the backup came from. Anything your clients wrote since that backup started will be discarded.
>
> **Download Files API outputs now.** Outputs written after the backup will be lost. Fetch the ones you need while the new release is still running.
>
> **Name the sessions whose files matter.** A session created since the backup loses its `/workspace` files unless we copy them.
>
> **Stop your clients when we announce the window.** Clients have to be stopped before we load the backup, and so do any workers that you started yourselves. We load into a second database, named with the suffix `_restored`, so a load that fails cannot harm the current one.
>
> **Expect some tool calls twice.** Unfinished agent turns run again after the restore, and their tool calls can repeat.
>
> **Report pauses and grants.** Tell us about any agent paused or any sandbox force-stopped since the backup. A restore lifts later pauses, including those from risk detection, so unless we are sure there were none, we will follow the "Keep a pause through a database restore" procedure. Tell us too if you rely on workload authorization grants. A restore can remove their credentials, and we will read the rollback rules for grants before we begin.